**Which Prompt Fits the Audit Question? A Decision Guide for the ICD-10 Connector in Claude**

Claude's ICD-10 connector covers the 2026 ICD-10-CM diagnosis codes and ICD-10-PCS inpatient procedure codes. An auditor or Clinical Documentation Improvement (CDI) specialist can pick a prompt by first settling what is being checked.

**If the question is whether a diagnosis code is as specific as it could be,** ask for the hierarchy, meaning the family tree of codes under a category. A sample request is "Show me the hierarchy of breast cancer diagnosis codes to identify if we're using the most specific code". The connector's `get_hierarchy` tool retrieves a full code family under a category prefix and shows parent-child relationships.

**If the question is which codes a diagnosis category contains,** name the category. For example: "What ICD-10 codes exist in the category E08 for diabetes due to underlying condition?" E08 is the category for diabetes that is due to an underlying condition. The `get_by_category` tool navigates diagnosis codes by single-letter chapter or by 3-character category.

**If the question concerns procedures instead of diagnoses,** review by body system. An auditor can write: "Find all gastrointestinal resection procedures by body system. Are we coding to the appropriate specificity level?" The `get_by_body_system` tool retrieves ICD-10-PCS codes for an anatomical system using the body system character, which is usually the second character of the code. "D" stands for Gastrointestinal.

One caution applies when reading results: category header codes serve as organizational groupings and are not valid for billing.